The old Compose directory is where a Docker Compose stack of self-hosted Claude Managed Agents ran before its upgrade, and its `.env` and `compose.config.yaml` are the files that you open and edit for a rollback. First, though, save a copy of the two files with those names from the new Compose directory. A repeated upgrade overwrites them, and your only copy of a secret might be inside.